**Planning next year's roadmap. What's the earliest date Claude Fable 5 could be switched off?**

June 9, 2027. Claude Fable 5 will be retired no sooner than that day, which falls one year after its release on June 9, 2026. Read the date as a floor and not as a scheduled shutdown: retirement can come on that day or later, but not before it.

Until then the model remains available with the status "Active (legacy)." For roadmap purposes, a cautious plan finishes any move off `claude-fable-5` before June 9, 2027. The successor to evaluate is Claude Fable 5.2, the current Fable model, which Anthropic suggests Claude Fable 5 users consider migrating to.